**Saving the syllabus map format as a Claude skill**

A skill is the way to make Claude's syllabus dependency-map format reusable. After Claude has drawn a graph showing which weeks of a course are locked by prerequisites and which are movable, the user can ask Claude to turn that format into a skill. The same style of map can then be applied to a different course, such as the one coming up next semester.